**Pooled budget for a group (Claude Enterprise)**

A pooled budget is one shared monthly budget that a group can optionally have on a Claude Enterprise plan, distinct from the per-user spend limit that applies to each group member. It only starts counting spend after it is created, so spend from before its creation isn't counted. The pooled budget resets each month.